Jarrod Ruhdland, Principal Engineer at Brex, gave a customer's assessment of the AI code review tool Greptile in Anthropic's case study. He said: "Despite having a tech stack that has repeatedly proven difficult for AI to grasp, Greptile has delivered consistent review insights with a good signal-to-noise ratio that has won over even our most discerning engineers." Brex is one of the enterprises that Greptile serves.